API keys and tokens for the Claude API do not belong in the provider block of Anthropic's beta Terraform provider, because a saved Terraform plan would hold them. The block carries `organization_id`, which is required on the Claude API, and the credential comes from elsewhere: `ant auth login` at a terminal or a Workload Identity Federation profile in a pipeline.

```hcl
variable "organization_id" {
  type = string
}

provider "anthropic" {
  organization_id = var.organization_id
}
```